A platform engineer, Sven, opened yesterday's Claude Code conversation in two terminal windows, asking about caching in one and about retries in the other. The next day he reopened it and part of the retry discussion was gone.

Both windows had resumed one session, so both were writing to a single transcript, the local file that stores the conversation. When such a session is resumed afterwards, messages from one of the two can be missing. Two simultaneous non-interactive `claude -p` runs that resume the same session have the same risk.

The remedy is `--fork-session`, which branches the conversation into a copy with its own session ID. Sven adds it to each `claude` command, so he runs this in both terminals:

```bash
claude --resume <session-id> --fork-session
```

Each window then has its own conversation, and both are kept.